**User lookup in Enterprise Managed Auth**

User lookup is the step in Enterprise Managed Auth for Claude connectors (Claude Team and Enterprise plans) where a connector's authorization server matches an identity assertion, a signed JWT, to a person. The search covers only members of the workspace that the assertion resolved to, a workspace being the customer's tenant in the product. The resulting access token is valid for that workspace alone. The `iss` claim selects the lookup method. An issuer URL with the exact host `identity.anthropic.com` marks a Claude-issued assertion, and the other kind comes from the customer's identity provider.